His old laptop wiped and returned, a developer maintaining a neighborhood library's book-recommendation kiosk realizes that the only copy of its Claude credential lived in a notes file on that machine. He signs in to the Claude Console hoping to view it again.

The Console can't show it a second time. A Developer API key, the secret that lets code call Claude, appears in full only once, when it is created. The fix for a lost key is to create a new one: open the API keys page at `platform.claude.com/keys/api-keys`, click **Create key**, name it and choose its settings.

This time he copies the key while it is on screen and stores it somewhere safe, such as a secrets manager. He then sets the new value in `ANTHROPIC_API_KEY`, which the SDK and the CLI read.